**One setting behind Claude Code's dollar figures**

Cost numbers surface in Claude Code through `/usage` and the status line, through `total_cost_usd` in the Agent SDK, and through the OpenTelemetry cost metric and events. The `--max-budget-usd` limit depends on the same pricing. To switch all of them from list price to an organization's contracted rates, deploy the managed `modelPricing` setting, which needs Claude Code v2.1.242 or later.